The job-post-builder skill in Anthropic's Small Business plugin covers the case where a user has not yet decided how interviews for a role will run. During role intake, the phase that collects details about the position, Claude is told to suggest a sensible default interview process based on role level and company size. It must then confirm that suggestion with the user before proceeding.